**Fetching one RBAC Role when its ID is known**

When the ID of a particular RBAC Role is already in hand, that role can be retrieved directly through the Claude API. The caller adds the ID to the roles path as `{rbac_role_id}` and issues a GET request. In the beta organization reference, this lookup by ID is the operation called Get RBAC Role.

```
GET /v1/organizations/rbac_roles/{rbac_role_id}
```